Workloads that reach Claude through a cloud platform can't be paid for from a subscription's monthly allowance, and using the Claude Console alongside that platform makes no difference. The allowance in question is the API credit bundled with Claude Max, Ultra, and Team plans, and it applies only to the Claude API. A subscriber who wants to spend it has to build on Claude Platform itself.